"Your team spends hours triaging CI failures..." is a model first line for an Anthropic Cookbook because it starts from a problem the reader has. By contrast, "We will build a research agent..." starts from the machinery being built, and introductions are told to avoid it. Both lines are examples from the cookbook-audit skill, the notebook review skill in the anthropics/claude-cookbooks repository, which asks introductions to lead with problem or value.